Collecting every row of the Claude API's beta cost report can take several requests. Repeat the original call, altering nothing except an added `page` parameter that carries the previous response's `next_page` cursor, for as long as `has_more` is true. An HTTP 410 means a data refresh expired the cursor and paging must begin again at page one. Here `$NEXT_PAGE` holds the cursor:

```bash
curl -G https://api.anthropic.com/v1/organizations/analytics/cost \
    -H 'anthropic-version: 2026-10-21' \
    -H 'anthropic-beta: analytics-usage-cost-2026-08-24' \
    -H "Authorization: Bearer $ANTHROPIC_API_KEY" \
    -d 'starting_at=2026-09-01T00:00:00Z' \
    --data-urlencode "page=$NEXT_PAGE"
```